**Is Scale the end of the road for Claude Message Batches API limits? We run on Claude Platform on AWS, if that changes anything.**

Higher limits are possible, under what's called the Custom tier. Scale allows 4,000 requests per minute and 500,000 batch requests (the individual parts of a Message Batch) in the processing queue. The general route to more is to contact sales through the Rate limits page in the Claude Console, at `platform.claude.com/spending/rate-limits`.

Your platform does change the step. On Claude Platform on AWS, and also on Claude Models on Google Cloud (Anthropic managed), open that same Rate limits page and use **Request higher limits** if you see it there.